A cap of 25 MB on what one call can save and 100 MB on what one call can send, each measured as the total of that call's files, applies to devices running an older release of Claude Desktop on 3P. On those devices the user also sees no separate prompt about files when Claude exchanges them with an administrator-deployed MCP server. This behavior belongs to versions earlier than Claude Desktop 19.56994.0.